"The cost of a task on Opus 5.5," written by Addy, compares Claude Opus 5.5 with Claude Opus 5 on the number of turns a task takes. Anthropic quoted it as follows: "On a well-scoped task, both models finish in about the same number of turns, and the price cut is all you get. The gap should be biggest on open-ended tasks, where a model can spend many turns on the wrong idea. No single number holds for every codebase, so measure it."